**"Too many checks in a short time." in Claude Tag**

"Too many checks in a short time." appears on Claude Tag's **Federated agent access** page, followed by how long to wait. It signals that the organization ran the gateway connection check too many times in quick succession. Checks by every admin in the organization count toward the limit. Entering a gateway address that is already registered reruns the check and counts as well, unless the **Skip the check** option is selected. The fix is to wait for the time the message names.